*We record status codes and latency for our Claude Sonnet 5.5 chatbot, and that's about it. Is that enough to notice when earlier reasoning gets invalidated?*

It isn't enough. Claude Sonnet 5.5 has preserved thinking, which binds each `thinking` block's `signature` to the system prompt, tools and messages that preceded it. A break is a property of a conversation, so each Claude API request log needs context:

- the conversation id and turn index
- the number of thinking blocks replayed in the request
- the HTTP status and, on a 400, the error text
- the request id

The `drop_block_probe.py` test script records these fields for every request, and production telemetry should record them too. The replayed-block count matters because a request that replays no thinking blocks has nothing to check, so its clean result proves nothing.